Generating fleet reports without leaving a Claude conversation is one of the actions promised in a Claude marketplace listing for MyGeotab data. The tool names on that listing that refer to dashboards and reports include `GetDashBoard`, `GetDashboardJson`, `GetExcel`, `GetReportData`, `GetReportSchedules`, `GetReportTemplateWithoutDetails`, `GetReportStorageFile` and `GetReportStorageFileFromCloud`. All eight are among the 24 tools of the MyGeotab MCP plugin.